# Decision guide: where does the user's reply to `AskUserQuestion` go?

When Claude calls `AskUserQuestion` in a Claude Agent SDK app (Python or TypeScript), your permission callback returns updated input that contains the original `questions` plus the user's reply. The reply has two possible homes: `answers`, an object keyed by question text, and `response`, an optional freeform string. Choose by what the user actually did.

**The user picked one option.** Store that option's `label` under the question's text in `answers`.

**The user picked several options on a question with `multiSelect` set to `true`.** Either shape works: an array such as `["Introduction", "Conclusion"]`, or one string with the labels joined by `", "`, giving `"Introduction, Conclusion"`.

**None of the options fit, and the user typed an answer to that question.** Claude's choices will not always cover what someone wants, so an app can append its own "Other" entry that takes text. What the user typed becomes the value in `answers[question]`. The literal word "Other" is not sent.

**The user dismissed the question card and wrote a general reply.** This is the only case for `response`. Set it when your interface offers that dismissal and the text does not address any particular question.

The distinction matters because `response` replaces the structured answers. With it set, Claude is given "The user responded: …" and not the list of per-question answers.

```jsonc
{
  "questions": [
    // ...
  ],
  "answers": {
    "Which sections should I include?": ["Introduction", "Conclusion"],
    "How should I format the output?": "A two-column table"
  }
}
```

Here the second value is text entered through an "Other" choice.